The Digital Omnibus provisional agreement of May 7, 2026 leads the EU AI Act entries in the AI Governance Currency Watch, a reference file of Anthropic's AI Governance plugin (anthropics/claude-for-legal). According to the file, the agreement moved the national sandbox deadline to August 2, 2027, shortened the transparency grace period to 3 months with a new deadline of December 2, 2026, added a prohibition on AI-generated NCII/CSAM and settled the high-risk deferrals. Final text was still pending formal adoption by the Council and Parliament, so the entry is tagged `[verify adoption status]`.